**Removing `"memory"` from `TOOL_CATEGORIES`**

`TOOL_CATEGORIES` is the list of tool categories picked for the agent in the `00-warmup` breakout of Anthropic's agent-sdk-workshop repository, and the starting config includes `"memory"` in it. The second suggested experiment is to delete that entry and run the breakout again. The company-briefing agent is then meant to show the behavior you saw in Stage 2 of the workshop's guided demo.

```bash
./workshop breakout 00-warmup
```